# How to run a shell command as a Claude Code background job

Claude Code can run a plain shell command in the background and list it next to your Claude sessions in agent view, the session overview that `claude agents` opens. Agent view is in research preview, so its shortcuts may change.

## 1. Start the job

From your shell, combine `--bg` with `--exec` and give the command. This example runs `pytest -x`:

```bash
claude --bg --exec 'pytest -x'
```

If agent view is already open, use the dispatch input at the bottom of the screen, where you would normally describe a task. Make `!` the very first character. It displays as a prefix, the text that follows is taken as the command, and pressing `Enter` launches it:

```text
!pytest -x
```

Both routes produce the same kind of job, in which the command runs instead of Claude.

## 2. Read the output

There are three ways to see what the command printed:

- Attach to the job's row in agent view.
- Press `Space` on the row to peek without attaching.
- Run the logs command from a shell, using the job's ID:

```bash
claude logs <id>
```

## 3. Collect the result in time

Claude Code keeps the captured output in memory only and writes none of it to disk. About five minutes after the command exits, the row and its output are cleaned up automatically. If the test run finishes while you are away for longer than that, the failure message is gone, so read whatever you need before the cleanup happens.